Step 7 of the `rfq-to-quote` skill in Claude for Manufacturing builds an internal estimating model according to each line's geometry path. Path C2 builds from the drawing. Path B uses a prior part's model saved as new, and the prior model is never overwritten. Path A works from text specs as a ROM (rough order of magnitude) only, and path C1 uses a STEP file treated as unverified. An integrity check runs before and after every CAD step. If Fusion is missing, the skill uses hand-entered features or no design step, labels that, and does not stop at step 7.